**Same email, separate accounts**

An IT administrator at an architecture firm is drawing up an inventory of the software accounts that staff hold. One engineer, Mei, appears to use a single work address both for her Claude Enterprise login and for the developer login behind an internal tool. The administrator is tempted to record this as one account.

It should be recorded as two. Mei has a Claude account, the kind on a free, Pro, Max, Team, or Enterprise plan, and a Claude Console account, the kind used to access the Claude API. Anthropic allows both under one email address, and the two operate independently of each other. A shared address does not merge them.

The inventory therefore gets one row for Mei's Claude account on the Enterprise plan and another row for her Claude Console account.